# How to adjust Claude Code's managed settings for Claude Desktop v20.24353.0

Three changes in Claude Desktop v20.24353.0 (2027-01-05) for third-party (3P) deployments are controlled from Claude Code's managed settings.

## Before adding anything

If the organization has never added a managed setting, follow "Add a key to Claude Code managed settings" in the docs. The first one can turn off other policies.

## Keep Desktop's skills, plugins and connectors out of the terminal

The release made Claude Desktop's skills and plugins available to Claude Code 2.1.359 in the terminal, on the same cloud account or gateway. In deployments without the Enterprise Admin Console, most remote connectors were included as well. Opting out takes three values:

| Key | Value |
|---|---|
| `syncClaudeAiSkills` | `false` |
| `syncClaudeAiPlugins` | `false` |
| `disableClaudeAiConnectors` | `true` |

## Make sure Bash hooks see command output

In Code sessions, a `PostToolUse` hook on Bash can run before its command has ended when the user writes during the command. The hook gets no output in that case. Set `CLAUDE_CODE_DISABLE_BACKGROUND_TASKS` to `1` to prevent it. Weigh the cost first: with that value, commands and subagents remain in the foreground.

## Stop listed marketplaces from updating themselves

Plugin marketplaces that appear in the managed settings started to update on their own in Code sessions with this release. Either of two measures prevents it. One is to pin a commit. The other is to add this to the marketplace's entry:

```
"autoUpdate": false
```